**Q: Is `cache_control` a set-once option on the first request of a message thread, like `system` and `tools`?**

No, it works the other way round. On a Messages API message thread (beta, header `message-threads-2026-08-12`), the follow-up "continue" requests must leave out `system` and `tools`, but caching each turn requires a top-level `cache_control` on every request, the create request and each continue alike. It is one of the thread's fixed fields, which have to stay the same across the thread; a mismatch in fixed fields returns a 400 `thread_fingerprint_mismatch`.

You don't pick the position yourself: the API applies the top-level setting to the last cacheable block of each request's `messages`. A thread caches nothing on its own, so without breakpoints you get smaller requests but no prompt caching.